A product owner collects complaints and feature ideas from users, but few of them ever become a specification. She wants to see a complete path from feedback to prototype.

Yusuke Kaji of Rakuten described one in Anthropic's Q&A on Claude Managed Agents, taken from one of Rakuten's products. First, an agent chatted with users to understand their needs and pain points, and it created tickets. Next came triage, which was done either by another agent or by human colleagues. Only if Rakuten decided to take a ticket on did the team work with agents to finalize the PRD, wireframe or prototype. The last stage was fast iteration, repeated until the team met its success criteria.